**Three Ways a Claude Code Hook Can Adapt to Its Context: A Comparison**

"Advanced Hook Use Cases" (references/advanced.md) is part of the hook-development skill in the plugin-dev toolkit, found in the anthropics/claude-plugins-official GitHub repository. Besides multi-stage validation, state chaining, performance optimization and cross-event workflows, it describes three patterns that change what a hook does depending on circumstances. They differ in where the hook looks.

| Pattern | Hook type in the example | What it consults |
|---|---|---|
| Conditional execution | Shell script | Environment variables such as `$CI` and `$USER` |
| Dynamic configuration | Shell script | The project file `.claude-hooks-config.json` |
| Context-aware prompt hook | Prompt evaluated by an LLM | The transcript at `$TRANSCRIPT_PATH` |

*Conditional execution* inspects the environment. In one example, an empty `$CI` makes the script print `{"continue": true}` and exit 0, so validation happens only in CI. In another, detailed checks are skipped when `$USER` equals `admin`. The listed use cases are different behavior in CI versus local development, project-specific validation and user-specific rules.

*Dynamic configuration* reads settings stored with the project. The script runs `cd "$CLAUDE_PROJECT_DIR" || exit 1`, tests whether `.claude-hooks-config.json` exists, and uses jq to read `strict_mode`, choosing strict or lenient validation. The sample file also contains `allowed_commands` and `forbidden_paths`.

*Context-aware prompt hooks* leave the judgment to the LLM, which can read the transcript file. The example is a `Stop` hook with matcher `"*"` that asks four questions: whether tests ran after code changes, whether the build succeeded, whether every user question was answered, and whether any work is unfinished. It tells the LLM to return 'approve' only if everything is complete.